**Terminal cursor placement in Claude Code's screen reader mode**

Screen reader mode, which you opt into with a flag, environment variable or user setting, has Claude Code hold the terminal cursor on the input caret. As a result, your screen reader's read-current-line command speaks the prompt you're editing. Typing is kept quiet as well. When you add characters at the end of the input line, or press `Backspace` there, Claude Code writes only the characters that change, and your screen reader echoes those characters alone.